A data analyst at a plant exports operation times and finds a column of bare numbers. Nothing says whether a 7 means minutes or hours, and she wonders how a quote would treat it.

The `quote-build` skill in Anthropic's Claude for Manufacturing plugin states setup in hours and run in minutes per piece. Where a file or record declares its unit, converting between minutes and hours is exact, and the conversion is shown once, as in "routing 7.00 min/pc = 0.117 h/pc".

Her export is the other case. A source of hours whose unit is undeclared is not used for that operation until the plant says what the unit is. The dataset's `time_unit_flag` is also carried onto the internal sheet, the estimator's working document that the customer does not see.